Per-turn settings are a tempting suspect when replayed thinking blocks start failing on the Claude API: one request streams and the next does not, or effort and the thinking settings vary with the question. Such changes are not the cause, since the preserved-thinking prefix check, which detects edits to the conversation before a block, does not compare them today. The uncompared fields are `stream`, `output_config` (including effort), `thinking`, `max_tokens`, `temperature` and other sampling parameters, `tool_choice`, `metadata`, `stop_sequences` and `service_tier`.